**Question:** I've got a video from Claude Motion and I'd like to keep working on it in Mirage. Is there something in the Claude marketplace that does that, or am I imagining it?

**Answer:** You are remembering correctly. The plugin is called Claude Motion to Mirage, and it is listed among the plugins in the Claude marketplace on claude.com. Its job is to import a Claude Motion video into Mirage so that you can edit the video further there. The direction is in the name: the video starts in Claude Motion and ends up in Mirage, where the additional editing happens. The listing carries an "Add to Claude" link for adding the plugin.